**Claude Fable 5's score at Balyasny?**

89.4%, against 86.1% for the firm's prior production model. Those figures come from Charlie Flanagan, Chief AI Officer of Balyasny Asset Management, in an interview Anthropic published on September 17, 2026. They apply to what he called "the relevant subset" of the firm's evaluation, across thousands of tasks. The evaluation is Balyasny's own, built on real-world financial tasks with verifiable outcomes, so the numbers are not a general benchmark result. Flanagan said Claude Fable 5 stood out most in complex planning, analysis and agentic execution.